# How to compact a chat conversation by hand in Python

Context compaction replaces a long conversation history with a summary, so that later Claude API calls send the summary instead of every earlier exchange. The `compaction_control` parameter of the Anthropic Python SDK automates this only for `tool_runner`. A chat application without tools, where the user drives each turn, implements compaction itself. The Claude Cookbook published this pattern on November 24, 2025, for Python 3.11 or higher and Anthropic SDK 0.74.1 or later.

The loop has five parts: track tokens after each response, compare them with a threshold, request a summary, replace the history with it, and let the next user message build on the summary.

In the code, `client` is a configured Anthropic client, `MODEL` is your model name, `COMPACTION_THRESHOLD` is your token limit and `SUMMARY_PROMPT` is your summarization instruction.

```python
messages.append({"role": "user", "content": user_input})
response = client.messages.create(
    model=MODEL,
    max_tokens=2048,
    messages=messages,
)
messages.append({"role": "assistant", "content": response.content})

usage = response.usage
total_input_tokens = (
    usage.input_tokens
    + (usage.cache_creation_input_tokens or 0)
    + (usage.cache_read_input_tokens or 0)
)
total_tokens = total_input_tokens + usage.output_tokens

if total_tokens > COMPACTION_THRESHOLD:
    summary_response = client.messages.create(
        model=MODEL,
        max_tokens=4096,
        messages=messages + [{"role": "user", "content": SUMMARY_PROMPT}],
    )
    summary_text = "".join(
        block.text for block in summary_response.content if block.type == "text"
    )
    messages = [{"role": "user", "content": summary_text}]
```

Order matters here. Both the user message and the assistant reply join `messages` before the check, so the summary request covers the latest exchange. The total adds cache writes, cache reads and output tokens to `input_tokens`. After compaction the list holds one user-role message.

For Opus 4.6, server-side compaction is the recommended choice, and it needs no SDK-level configuration.